A business whose brand data sits in a SearchAtlas brand vault can have a completely new marketing website generated from that data via SearchAtlas Website Studio. The guided flow begins at brand intake and moves on to market research, then design selection and content generation. In the SearchAtlas Toolkit plugin for Claude, this end-to-end workflow is the `/build-website` command.